Two founders of a bicycle courier company have gathered a stack of company papers for their first business bank account. The bank gave them a list of what it wants, and they are unsure whether everything on it is covered and whether any paper is too old.

The skill for this job is orla-recipe-account-opening-pack, part of the Orla Finance Ai Recipes plugin on the Claude marketplace, which packages finance recipes as skills. It checks a company's document pack for opening a business bank account. It works from the bank's own list, going through it item by item, and it checks issue and expiry dates. The founders attach their file for the skill to work on. The skill also covers a bank's periodic review, so it applies again if the bank later reviews the account.